**Will filtering by update time catch every change to Claude Academy enrollments?**

*I've built plenty of delta syncs. I'm assuming `updated_at_gte` surfaces removals and edits, so my mirror for our Claude Enterprise org stays exact. Anything I'm missing?*

That assumption doesn't hold for the Admin API's Claude Academy enrollments endpoint. The `updated_at_gte` filter doesn't report an enrollment that leaves the list, which happens, for example, when a member leaves your organization or deletes their Claude Academy data. A mirror fed only by this filter would keep those rows.

Some other changes can slip through too. The filter might not return an enrollment when its member rejoins your organization, when an email address changes, or when a course title changes.